Marisol runs a four-person bookkeeping firm whose clients all keep their books in QuickBooks. Her team already uses Claude, and she wants to know whether their monthly client work could happen there too. The connector aimed at firms like hers is Intuit Accountant Suite, listed in the Claude marketplace. A connector links Claude to an outside service, in this case the QuickBooks books of a firm's clients. The listing sums up its purpose in one line: "Categorize, reconcile, close and report on QuickBooks client books, built for accounting and bookkeeping firms." Those four jobs match Marisol's monthly cycle of sorting transactions, checking accounts against statements, finishing the period and producing reports. To start, she opens the Intuit Accountant Suite page in the marketplace and selects "Add to Claude."